Released on November 24, 2025, Claude Opus 4.5 has two separate cutoff dates. The training data cutoff is August 2025, meaning that its training data runs through that month. The reliable knowledge cutoff comes earlier, in May 2025, and is defined as the date through which the model's knowledge is most extensive and reliable. Both cutoffs fall before the release date of this model, which is now deprecated.